**Q: Is the `agents/`, `environments/`, `vaults/`, `deployments/` split mandatory for `ant apply`?**

No. The Anthropic CLI's `ant apply` (`ant` 2.18.0 or later) also accepts one directory per agent, with the related Claude Managed Agents resources beside the agent file:

```
agents/<agent-name>/agent.md
agents/<agent-name>/environment.yaml
agents/<agent-name>/vault.yaml              # needs type: vault
agents/<agent-name>/deployment-<name>.yaml
```

A file named for its kind alone, such as `agent.md` or `environment.yaml`, takes the directory's name. The vault file needs extra care: a filename never identifies a vault, and this one sits outside `vaults/`, so it must contain `type: vault`.